**Q: Claude should be able to look things up in our engineering knowledge base. The search tool is already wrapped as an MCP server, but nothing outside the office network can see it. What is the feature for this called?**

The feature is MCP tunnels. A Model Context Protocol (MCP) server that is private is out of Claude's reach, and an MCP tunnel gives Claude a path to that server. An internal knowledge base that you want Claude to search is exactly this case. The tunnel's connections start inside your network, so the server doesn't need a public endpoint.

MCP tunnels are available in Claude Enterprise. On Claude Platform they are in research preview, and you request access before using them.